A capacity spreadsheet for a sports-statistics app has one blank cell: helper agents per request. The developer wants a single number for Claude Fable 5.2 to fill it.

No such number exists. How often Claude Fable 5.2 starts a subagent, a separate agent to which it delegates part of the work, depends on the tasks and on the harness, meaning the tools and prompts around the model. Anthropic's testing showed both ends. On short tasks with a minimal subagent tool, the model rarely started one. Inside an agentic coding product whose prompts invite delegation, it delegated readily.

The developer should therefore observe the app's own tasks in its own harness. If the model starts more subagents than those tasks need, the first thing to review is any line in the system prompt, skills or agent files that tells it to delegate.